Two unrelated-looking rows, one per project endpoint, may describe the same piece of work in Claude Enterprise analytics. This happens after someone upgrades a classic project: the original is archived and keeps its chats, while a project in the new projects experience starts under a separate `chan_` ID. The Claude Enterprise Analytics API returns no field that links the pair. Usage in the new experience is not added to classic project figures, which can therefore drop as people move over.